**I've been hunting for the Zoom permissions for Information Barrier policies and can't find a category with that name. Where are they, and which ones let me change a policy?**

Look under Meeting. In the Zoom plugin's classic OAuth scope reference (anthropics/knowledge-work-plugins repository), the four information barrier scopes are listed in the Meeting category. Two are for viewing: `information_barriers:read:admin` and `information_barriers:read:master` are described as "View information barriers" and cover listing Information Barrier policies and getting a policy by ID. The other two are the ones that change policies: `information_barriers:write:admin` and `information_barriers:write:master` are described as "View and manage information barriers" and cover creating, updating and removing a policy. Within each pair, the `:admin` and `:master` scopes list the same APIs.